**Async tools in Claude Managed Agents**

Async tools are a session setting in Claude Managed Agents, which is in beta under the header `managed-agents-2026-04-01`. With the setting on, an agent can keep working and can respond to user messages while its tool calls are still running. The agent makes those calls from short scripts that it writes itself. The feature addresses a specific problem: an agent that calls a slow tool can otherwise go quiet for minutes, and users can't ask it anything until the tool returns. The agent's model must support async tools.